**Availability and Data Eligibility Are Separate Questions for Agent Skills**

Whether a feature can be called and how its data is handled are answered independently on Claude Platform. Agent Skills, the packages of instructions and resources that Claude loads when relevant, show the difference clearly: they are broadly available, yet they fall outside two data handling arrangements.

On availability, there is no model restriction, since Skills work with all Claude models. The Claude API, Claude Platform on AWS and Claude Models on Google Cloud (Anthropic managed) each list Skills as Available for the Messages API and for Managed Agents. Microsoft Foundry is narrower. There, Skills are offered through the Messages API with all models, on Hosted on Anthropic deployments only, and the skill version download endpoint is unsupported.

On data handling, Skills carry two statuses:

| Arrangement | Status for Agent Skills |
| --- | --- |
| Zero data retention (ZDR) | Not eligible |
| HIPAA | Not eligible |

For ZDR, the consequence is that Skill definitions and execution data are kept under Anthropic's standard data retention policy.

Both statuses apply to the same two kinds of traffic. One is the `/v1/skills` endpoint. The other is `/v1/messages` when the call uses `skills`. The second case is the easier one to overlook, because the request goes to the ordinary Messages endpoint. A `/v1/messages` call that uses Skills is neither ZDR eligible nor HIPAA eligible.